# How many requests fit in one Claude Message Batch

One Message Batch in the Claude API holds up to 100,000 individual requests, and it cannot be empty, because the minimum is 1. Every one of those requests pairs a developer-chosen identifier, `custom_id`, with its own Messages API creation parameters, which sit in an object called `params`. These objects are collected in the `requests` array of the body sent to `POST /v1/messages/batches`. A single item looks like this, with `MODEL_ID` standing in for a real model name:

```json
{
  "custom_id": "greeting_42",
  "params": {
    "model": "MODEL_ID",
    "max_tokens": 500,
    "messages": [{"role": "user", "content": "Hello there."}]
  }
}
```